Across six repositories, Henrik's platform team keeps a set of code review instructions for Claude in sync by hand. Nobody can tell which revision a given repository has, and one product team has its own guide with the same name.

Claude Code plugins fit this case. A plugin is a versioned bundle of skills, hooks, and commands, where a skill is an instruction set that Claude loads on demand. The root `.claude/skills/` folder serves skills shared within one repository, but when shared skills need their own version history or must work across repositories, they should be packaged as a plugin instead.

The name clash disappears as well. Plugin skills use a `plugin-name:skill-name` namespace, so they never collide with per-directory skills, including the product team's local guide. Henrik's team versions and updates the instructions in one place rather than editing six copies.